**Q: I'm new to this. If I add the Functionize MCP plugin to Claude, is the skill called `functionize` supposed to kick in whenever I bring up Functionize?**

Yes, that is what its description asks for. The `functionize` skill is one of two skills in the Functionize MCP plugin in the Claude marketplace, and its description says to activate it whenever the user mentions Functionize or the Functionize agent session. Its stated purpose is to "Operate and reference the Functionize Agentic Studio test platform and its conversational agent session." The skill thus covers both working the Agentic Studio test platform and serving as a reference for it, and the same goes for the platform's conversational agent session.